Forty people at a manufacturing company moved to unified Claude, which combines chat and Claude Cowork. Their Claude Enterprise admin, Gareth, has to report whether those same forty now cost more and whether they work differently. Comparing two company-wide monthly totals would mix them in with everyone else.

He can follow the same members through three sources. First, the Analytics API's usage and cost data (beta) gives spend by day for those members, before and after the move. Second, the Analytics API's activity data shows how much of their unified Claude activity is chat and how much is sessions, meaning cloud sessions where agentic work runs plus the Cowork desktop app. Third, the "How agentic is their work?" chart (beta) in Analytics adds the wider view across products. The result sets the change in spend next to the change in how they work. Only the Primary Owner can turn on the Analytics API and create its key.